**The project has the files, yet Claude can't read them**

Amara, a records librarian, has imported her "Retention schedule" project into Claude Desktop connected to Claude for Government. The import put a folder on the project, but when she asks about its documents in Chat, Claude can't read them. She has started attaching the files one at a time.

This is expected after an import. In Chat, Claude can't read a folder that the import put on a project until she adds the folder to the project again. Amara should add that folder to the project once more. For projects that came in a zip file exported from another computer, using the files in Chat takes two steps: add the folder again, then start a new chat. She also needs to accept that project's instructions on the new computer.